**What learners build in AI Fluency for Scientists**

AI Fluency for Scientists (beta) on Claude Academy has learners build three things as they go:

- A workspace where Claude already knows their research, so they can stop explaining it.
- An agent that finds the new papers in their field and reports to them every week.
- A five-task benchmark that shows whether a new model is better at their work.